Automatic controls in claude.ai Security posture, `sso_enabled` among them, normally take their result from a check of the current value against the recommended value. An attestation, which is a person's recorded statement about the control, can decide the result in place of that check while it is in effect. The Compliance API response contains one exception: when an automatic control is attested as Completed while its check fails, the response gives `failed`.